Running MCP (Model Context Protocol) OAuth validation on a vault credential takes a POST to /v1/vaults/{vault_id}/credentials/{credential_id}/mcp_oauth_validate. The response has its own Go type, `*anthropic.BetaManagedAgentsCredentialValidation`, rather than the `*anthropic.BetaManagedAgentsCredential` that a fetch or update returns. Go developers make this call through the Anthropic Go SDK's beta method `client.Beta.Vaults.Credentials.MCPOAuthValidate`, passing the credential's ID and a params struct.

```go
// params is an anthropic.BetaVaultCredentialMCPOAuthValidateParams
validation, err := client.Beta.Vaults.Credentials.MCPOAuthValidate(ctx, credentialID, params)
```